To run `ant apply` against the Claude API without a stored key, a GitHub Actions job first saves a GitHub OIDC token to a file:

```bash
curl -fsS -H "Authorization: Bearer $ACTIONS_ID_TOKEN_REQUEST_TOKEN" \
  "$ACTIONS_ID_TOKEN_REQUEST_URL&audience=https://api.anthropic.com" \
  | jq -r .value > "$ANTHROPIC_IDENTITY_TOKEN_FILE"
```

Requesting that token depends on the `id-token: write` permission, while pushing `claude-lock.json` afterward depends on `contents: write`. Besides `ANTHROPIC_IDENTITY_TOKEN_FILE`, which holds the file's path, the job sets `ANTHROPIC_ORGANIZATION_ID`, `ANTHROPIC_SERVICE_ACCOUNT_ID` (a `svac_...` value) and `ANTHROPIC_FEDERATION_RULE_ID` (an `fdrl_...` value). Together these configure Workload Identity Federation.